**If I fire off a slash command while Claude Code is still answering, does it cut the answer off? I remember /theme making me wait.**

Normally Claude Code queues a command sent mid-response and runs it once the current turn has finished. Some commands skip the queue: `/status`, `/tasks` and `/usage`, for example, run immediately and leave the response uninterrupted.

Your memory of `/theme` matches older behavior. Before v2.1.234, Claude Code held dialog commands in the queue until the turn ended. From v2.1.234 on, dialog commands such as `/theme` and `/help` also open right away when you are using fullscreen rendering. That immediate opening is specific to fullscreen rendering.